An event-planning firm organizes each conference as a project in Claude, with one main conversation and several threads branching from it. A developer writing a handover archive cannot decide which list to query, since it is unclear where each thread ran.

For the new projects experience, the location does not matter. The Compliance API returns these sessions, meaning a project's conversation and its threads, from the remote session endpoints wherever they run. A Claude Enterprise organization lists them at `/v1/compliance/apps/sessions/remote` with a Compliance Access Key scoped `read:compliance_user_data`, then keeps the sessions whose `product_surface` value, the label for the product, is:

```
claude_projects
```

The local session endpoints can be skipped for this job. Coverage of the new projects experience is in beta, unlike Cowork's stable coverage in the same endpoint family.